**Q: Claude-issued assertions pass against our connector. How do I build an environment for the kind that the customer's IdP signs?**

Use a Claude organization that signs in through Okta. Such an organization can test both kinds of Enterprise Managed Auth assertion, identity provider-issued and Claude-issued. To create one:

1. Get an Okta org from the Integrator Free Plan at https://developer.okta.com/signup/.
2. Verify a domain and set up SSO for your Claude Team organization.
3. Give each test user an address on that domain.
4. Sign in to Claude through SSO before you test.

End-to-end tests require a Team or Enterprise plan and an Owner or Primary Owner. In the connector's auto-connect setup, identity provider-issued assertions appear as **IdP-managed** under **Identity source**.